Nobody on a language-learning app's team can say who last changed their Claude API setup or when. One engineer pastes long HTTP commands from a notes file to try things out, and the settings exist only in that file and in her memory. The team would like quick terminal access and definitions they can keep as files under version control.

The `ant` CLI addresses both wishes. Anthropic launched it on April 8, 2026, as a command-line client for the Claude API. It brought three things: faster interaction with the Claude API, native integration with Claude Code, and versioning of API resources in YAML files.

With the `ant` CLI, the engineer could replace her pasted commands with a purpose-built client, and the team could keep its API resources as versioned YAML files. Teammates already working in Claude Code got the native integration as well.